**Q: We deploy a remote MCP server to everyone through Claude Desktop. It has skills and its own search tool, and its name is ugly. What can I configure?**

All three are handled in the server's entry in `managedMcpServers`, the managed setting for Model Context Protocol (MCP) servers. Claude Desktop v20.24353.0 (2027-01-05) added these fields:

- `displayName` sets the name that users see.
- `skillsEnabled`, available on remote entries, lets Claude use the skills that the server offers. It is off by default, so you have to turn it on.
- `replacesBuiltinTools.WebSearch` names the tool of that server that runs Claude's web search.

If Claude ignores your server's skills, check first that the entry is a remote one and that `skillsEnabled` is on.